Amara, a security analyst, has narrowed an odd burst of spreadsheet writes to one add-in session and one workbook. She still can't put a name to it, and she is about to email the whole department to ask.

Her company deploys Office agents against its own model provider. In these direct provider deployments (Amazon Bedrock, Google Vertex AI, or a gateway), the spans sent to a custom OpenTelemetry collector, meaning the timed records in each trace, include no `user.email` or `user.account_uuid`. The link to a person comes from correlating the session with identity provider logs. Three sources serve:

- Entra sign-in events
- gateway access logs
- the bootstrap endpoint's request log, since that endpoint receives the user's Entra ID token as a Bearer header

Amara takes the session she isolated with `session.id` and `document.url` and correlates it against whichever of these logs her deployment has.